An incident commander who needs to push a public-status-page or internal update during an active incident is the user that the Rootly plugin's marketplace listing has in mind for one of its tools. That tool works in two steps: it first writes a draft status update aimed at stakeholders, and nothing is posted until explicit confirmation is given. In the Rootly plugin for Claude, it is named `announce`.